When `auth.claude.com` answers a request with `invalid_request`, one thing to check is whether the PKCE challenge was left out. Claude Platform OAuth (beta) has no authorization request for which that challenge is optional: every one of them needs it, with `S256` as the method. The standard that defines this requirement's mechanism is RFC 7636, known as PKCE.